`error.details.error_code` is the field in an error response body where the Claude API's Create a Message endpoint (`POST /v1/messages`) puts a specific error code. Values such as `image_dimensions_too_large` or `thread_already_continued` appear there and identify the exact reason for a rejection. These codes are not the only possible failures, because any Claude API method can also return the general HTTP errors.